**The "Streaming thinking summaries" example**

"Streaming thinking summaries" is an Anthropic example for the Claude API that shows a summary of Claude's thinking as it arrives and then shows the answer. Summary text comes from this setting inside the `thinking` request field:

```json
"display": "summarized"
```

Timing depends on the model. On Claude Opus 5.6 and Claude Sonnet 5.6, each summary arrives after the reasoning ends, and no request setting changes that. Those two models can also return an empty thinking block with `"summarized"`, even in a response that ends normally.